Not every exit from a Claude Managed Agents stream loop is a success, so a client needs to recognize the failed case and find its error state. After leaving the loop, it looks up that state with `sessions.retrieve()`, which is `client.beta.sessions.retrieve(session.id)` in the TypeScript SDK. The trigger for this path is a `session.status_idle` event whose `stop_reason.type` equals `retries_exhausted`. That value marks a terminal failure, in contrast to `end_turn`, which marks normal completion.